**Tracing a surprising number back to its code**

The night before a group meeting, an epidemiology student notices that the effect size in his Claude Science chat is twice what he expected. He considers redoing the whole analysis in a spreadsheet just to see where the value came from.

Claude Science gives him two quicker first steps. He can ask Claude how the number or figure was made. Then, since code has already run, he can use the Reviewer in the chat's activity panel, which checks Claude's claims and figures against the code and its output. He starts it by selecting **Review** in that panel.

Neither step replaces his own judgment. Claude can make mistakes, so he should check any result himself before he relies on it, including the effect size that he plans to put on his slide.